`meeting_summary:write` and `meeting_summary:write:admin` belong to the Zoom Meeting group of Zoom's classic OAuth scopes. The first is described as "View and manage your meeting summaries" and the second as "View and manage all user meeting summaries". In the Zoom plugin's `classic-scopes.md` reference (anthropics/knowledge-work-plugins), each lists exactly one associated API, and it is the same for both: Delete a meeting or webinar summary.